A solo developer making a stargazing companion app keeps a note of exact commands, afraid that Claude Code's API help works only with special syntax. The `claude-api` skill, bundled with Claude Code, accepts both styles. An ordinary sentence works:

```text
Build a streaming chat UI with the Claude API in TypeScript
```

So do subcommands, for migrating a project or for setting up an agent on Claude Managed Agents (beta):

```text
/claude-api migrate this code base to the latest Claude Opus model and re-tune effort
```

```text
/claude-api managed-agents-onboard
```

Whichever form he uses, the skill loads the documentation for the relevant language and guides Claude through the implementation with current API patterns and best practices. For his TypeScript chat screen, the plain sentence is enough.